Oleg has inherited a calling integration at a tutoring company. Endpoint addresses are scattered across dozens of files, and an event handler throws an error whenever a message carries a value it doesn't recognize. He wants the code to survive future changes on Zoom's side.

The partner-built Zoom plugin for Claude, in Anthropic's knowledge-work-plugins repository, gives a version drift strategy for Zoom Phone in its phone skill. It has four practices:

- Normalize inbound payloads in one adapter layer.
- Keep endpoint constants centralized by version target.
- Feature-flag optional payload fields.
- Keep webhook handlers and handlers for Smart Embed, the embedded Zoom Phone iframe, tolerant of added fields and enum expansion.

The second practice gathers Oleg's scattered addresses in one place, and the fourth addresses his crashing handler, since enum expansion means new values appearing in a field.